# Which request form lists external keys on your platform?

List External Keys is a beta organization endpoint of the Claude API that returns the external key configs in the caller's organization. Its path, `/v1/organizations/external_keys`, is called with GET and closes the URL in all three documented forms. The host and the credentials depend on where the organization accesses Claude.

**Direct Claude API access.** Choose this form when you hold an Anthropic API key. The key is sent as a bearer token.

```bash
curl https://api.anthropic.com/v1/organizations/external_keys \
    -H 'anthropic-version: 2026-10-21' \
    -H "Authorization: Bearer $ANTHROPIC_API_KEY"
```

**Claude Platform on AWS.** This form signs the request with AWS Signature Version 4 (SigV4). It uses a regional host, AWS credentials with a session token, and a workspace ID header.

```bash
curl https://aws-external-anthropic.$AWS_REGION.api.aws/v1/organizations/external_keys \
    -H 'anthropic-version: 2026-10-21' \
    --aws-sigv4 "aws:amz:$AWS_REGION:aws-external-anthropic" \
    --user "$AWS_ACCESS_KEY_ID:$AWS_SECRET_ACCESS_KEY" \
    -H "x-amz-security-token: $AWS_SESSION_TOKEN" \
    -H "anthropic-workspace-id: $ANTHROPIC_AWS_WORKSPACE_ID"
```

**Google Cloud, Anthropic managed.** Here the bearer token is an access token printed by `gcloud`, and the Google Cloud project is part of the URL.

```bash
curl https://claude.googleapis.com/v1/projects/$ANTHROPIC_GOOGLE_CLOUD_PROJECT/locations/global/claudeOrganization/invoke/v1/organizations/external_keys \
    -H 'anthropic-version: 2026-10-21' \
    -H "Authorization: Bearer $(gcloud auth application-default print-access-token)"
```

One line is shared by all three commands: `anthropic-version: 2026-10-21`. The endpoint treats `anthropic-version` as an optional header, and `2026-10-21` is the value that Anthropic's examples send.

To decide, look at the credential in hand. An Anthropic API key points to `api.anthropic.com`, AWS access keys on Claude Platform on AWS point to the `aws-external-anthropic` host, and gcloud application-default credentials point to `claude.googleapis.com`.